**Vendor prefix in an MCP extension identifier**

The vendor prefix is the first part of a Model Context Protocol (MCP) extension identifier, which has the format `{vendor-prefix}/{extension-name}`. Official extensions use `io.modelcontextprotocol` as their prefix. A third-party extension should use a reversed domain name that its author owns, much like Java package naming, in order to avoid collisions. The owner of `example.com` would therefore use `com.example/` and write:

```
com.example/my-extension
```